A retailer runs its product-question chatbot through Amazon Bedrock. Most shoppers ask about sizes, a few ask for detailed comparisons, and the developer wants one setup that stays quick on the first kind and careful on the second.

Adaptive thinking fits mixed traffic, since Claude decides per request whether to reason. On Amazon Bedrock it is available through the Messages API on these models:

* Claude Fable 5.1 and Fable 5
* Claude Mythos 5.1 and Mythos 5
* Claude Opus 5.5, Opus 5, Opus 4.8 and Opus 4.7
* Claude Sonnet 5.5 and Sonnet 5
* Claude Haiku 5.5

She picks one and sets `thinking` to `{"type": "adaptive"}`. Amazon Bedrock (bedrock-runtime) has a separate list, which includes models absent here such as Claude Opus 5.6 and Claude Sonnet 5.6, so she should check which one her code uses.